`global.anthropic.claude-fable-5-2` and `global.anthropic.claude-mythos-5-2` are examples of inference profile IDs, the identifiers used to call Claude Fable 5.2 and Claude Mythos 5.2 on Amazon Bedrock. Both models are available there on the `bedrock-runtime` endpoint only. Claude Mythos 5.2 has a further condition: it's limited to organizations verified through Anthropic's verification programs, such as the Cyber Verification Program.